The iOS Simulator pane in Claude Code Desktop is where you watch Claude verify its own changes to an iOS app. Claude installs the app on a simulated device, taps through it, and reads the screen to check the result. The first time Claude uses a particular simulator device, the desktop app might ask you to allow it. The pane is in public beta on macOS.